**Q: In srt's filesystem config I use `allowRead` to reopen part of a `denyRead` region. The network request rules work the same way, right?**

No. In the Anthropic Sandbox Runtime (srt), the network lists are named and written like the filesystem's, but a network `allowRead` doesn't reopen `denyRead`. For requests, a deny beats an ask (a request referred for a decision), and an ask beats an allow. Exceptions go in the entry's `unless` list. This `denyWrite` entry under `network` blocks pushes and makes an exception for one organization:

```json
"denyWrite": [
  {
    "path": "git.example.com/**/git-receive-pack",
    "unless": ["git.example.com/my-org"],
    "reason": "Push to my-org only"
  }
]
```